Two volunteers maintaining a chess club's game-annotation bot disagree. One says a key for calling Claude on AWS can only be made by clicking through the console; the other remembers producing one from code. Their bot's hosting tool cannot sign AWS requests, so the answer matters.

Each is partly right. Claude in Amazon Bedrock accepts bearer tokens, which AWS calls Amazon Bedrock API keys, in two types: short-term and long-term. The Amazon Bedrock console generates either type. AWS's token generator libraries are a second route for short-term tokens.

A short-term token lasts up to 12 hours or until the AWS session that generated it ends, whichever comes first, and works only in the region where it was generated. A long-term token lasts until its expiration date, or indefinitely if it has none, and AWS recommends it only for exploration. The API keys page of the Amazon Bedrock User Guide has generation instructions.